**After switching a session to async tools, URLs from our lookup tool stopped being fetchable right away. What changed?**

With async tools in Claude Managed Agents (beta), Claude no longer calls custom tools directly. It calls them from scripts. `web_fetch` opens only URLs that have appeared in the session through an accepted place, and a custom tool result from a script needs two steps before its URL can count. Claude must first read that the script has ended. After that, Claude must write the whole URL in a message or in a later script. Once both have happened, the URL can count, unless the result is marked `is_error: true`. Be aware that this applies even when the tool merely repeats input that a script built, so keep `allowed_domains` set on `web_fetch`.